**Q: Do companies other than Anthropic write skills so Claude handles their software better? I'd love to see an example.**

Notion is the example that Anthropic highlights. The README of the anthropics/skills GitHub repository has a heading called "Partner Skills," which says skills are a great way to teach Claude how to get better at using specific pieces of software. Skills are folders of instructions, scripts and resources that Claude loads dynamically for specialized tasks. Anthropic writes there that as it sees example skills from partners, it may highlight some of them. The partner listed is Notion, with a link to a page titled "Notion Skills for Claude."